# Troubleshooting: archiving a WIF issuer or service account returns 400

**Symptom.** A cleanup script that calls the Claude Platform Admin API tries to archive a Workload Identity Federation (WIF) issuer (`fdis_...`, a registered OIDC provider) or service account (`svac_...`, a non-human identity) and gets a `400` response.

**Cause.** A live federation rule (`fdrl_...`), the resource that binds an issuer to a service account, still references it. Neither an issuer nor a service account can be archived while that reference is live.

**Fix.** Archive the rule first. In the Python SDK, `client.organization.federation.rules.list()` takes an optional `issuer_id` filter that finds the rules tied to an issuer:

```python
client = anthropic.Anthropic()

rules = client.organization.federation.rules.list(
    issuer_id="fdis_01ABCDEFabcdef0123456789XY"
)

for rule in rules:
    print(f"{rule.id}: {rule.name}")

rule = client.organization.federation.rules.archive("fdrl_01ABCDEFabcdef0123456789XY")
print(f"id: {rule.id}")
print(f"archived_at: {rule.archived_at}")

issuer = client.organization.federation.issuers.archive(
    "fdis_01ABCDEFabcdef0123456789XY"
)
```

The rule's `archive` call returns the rule with its `id` and `archived_at`. Repeat it for each live rule in the listing before archiving the issuer.

**Related questions**

*Is it safe to rerun a script that stopped halfway?* Repeating an archive call is harmless. Archiving is an idempotent soft delete, so the call succeeds on a resource that is already archived.

*Why did the rule vanish from the listing?* Lists omit archived resources by default. Passing `include_archived=true` brings them back into view.

*Would an Admin API key work for this script?* It would not. The service-account, issuer and rule endpoints reject Admin API keys even for reads, and they require an `org:admin` OAuth token.